**Any risks with letting Claude create and analyze files?**

Anthropic names one directly. Its September 9, 2025 announcement warns that Claude's file creation feature gives Claude internet access to create and analyze files, and that this "may put your data at risk." Anthropic's instruction to users is to monitor chats closely when using the feature. The warning applies to the feature that lets Claude create and edit Excel spreadsheets, documents, PowerPoint slide decks and PDFs in Claude.ai and the desktop app.